A **Needs certificate** badge next to an MCP tunnel's name in the Claude Console goes away once a CA certificate is added. With MCP tunnels, a research preview on Claude Platform, the proxy container terminates inner TLS using a server certificate signed by a certificate authority (CA) under the developer's control. Providing the CA's certificate, `data/ca.crt` in the quickstart, is done on the tunnel detail page by file upload or paste through **Add certificate**.